For a workshop, an instructor named Helen builds a tiny MCP test server with one tool that changes a note and a way to read the note back. In the MCP Inspector the change runs, yet the next read returns the original text.

The cause lies in how her server is built. It targets the modern era, the 2026-07-28 revision of MCP, where connections are sessionless and per-request. Her handler is stateless and constructed anew for each request, so it cannot hold state between calls. The mutation runs against a throwaway server instance, and the following read never sees it.

A write-then-read demo therefore cannot depend on such a handler remembering anything. The Inspector's own test servers respect the same limit: `test-servers/configs/subscriptions-modern-http.json` leaves out the `update_resource` tool that its legacy counterpart includes.